**Fields of a citation object**

A citation object in a Claude API response describes one reference to a supplied document. Its `type` gives the citation format, `cited_text` holds the passage taken from the document, and `document_title` names the document that was cited. When the document is plain text, `type` is `char_location`. With the Anthropic Python SDK, these are attributes of each item in a text block's `citations` list:

```python
citation_dict = {
    "type": citation.type,
    "cited_text": citation.cited_text,
    "document_title": citation.document_title,
}
```